A help bubble on a clinic's scheduling screen appears only when the pointer rests over a small icon, and Farah, a QA analyst, wants to check it without pressing anything. The `mouse_move` action in the computer toolset of the Claude API's beta Messages API fits this job. Its input, `BetaComputerMouseMoveInput`, moves the cursor to a specified (x, y) pixel coordinate.

```json
{
  "type": "tool_use",
  "id": "hover_help",
  "input": {"coordinate": [812, 96]},
  "name": "mouse_move",
  "toolset_name": "computer"
}
```

The action's description sets a firm limit: "Use this ONLY to hover without clicking; otherwise use a click action directly." Farah's hover check qualifies. Her next test, which presses the Save button, does not, so it calls for a click action such as `left_click` with no `mouse_move` ahead of it.